**Q: For a low-cost hobby bot in Go, should I dig up an older-generation Claude model instead of Opus?**

Stay with the current generation. When Claude API Go code needs a cheaper tier than Claude Opus 5.6 (`"claude-opus-5-6"`, the recommended default), the ids to use are `"claude-sonnet-5-6"` or `"claude-haiku-5-5"`.

Switching means changing the string in the `Model` field:

```go
params := anthropic.MessageNewParams{
    Model:     "claude-haiku-5-5",
    MaxTokens: 16000,
    Messages: []anthropic.MessageParam{
        anthropic.NewUserMessage(anthropic.NewTextBlock("Tell me a fact about owls.")),
    },
}
```

Write the id as a string even if your SDK release has no typed `anthropic.ModelClaude*` constant for it. Those constants lag launches, while string ids work on every SDK version.